**`system` and `description` text of a sourced-findings worker**

The `system` prompt of the "Web researcher" worker (`claude-haiku-5-5`) in Claude Managed Agents (beta) sets scope and output: answer exactly the question given, and report concise findings with a source URL or file path for every claim. Its `description` summarizes the role and how to brief it. Both are arguments of `client.beta.agents.create` in the Python SDK:

```python
description="Fast, low-cost, read-only researcher. Give it one well-scoped question; it searches, reads, and reports findings with sources.",
system="Answer exactly the question you are given. Search and read as much as you need, then report concise findings with a source URL or file path for every claim.",
```